A grant-writing assistant for small charities drafts long applications with a fast model. When a draft starts to wander, the developer's code halts the run, sends a summary to a smarter model, pastes the reply into a new prompt and starts again. The handoff logic is brittle, and she would like the guidance to arrive while the draft is still being written.

The Claude API's advisor tool, launched in beta on April 9, 2026, defined this division of labor. It paired two models. The executor was the faster model doing the work, and the advisor was a higher-intelligence model that supplied strategic guidance mid-generation. In her app, the drafting model takes the executor role and the smarter model takes the advisor role. To use the tool at launch, requests had to include the beta header `advisor-tool-2026-03-01`.